**Two extra probes in a Claude cost search, compared**

An eval-driven search for a cheaper Claude configuration tests *cells*, each a model paired with an effort level. Two single-cell additions to that search are easy to confuse, although they answer different questions.

| | Quality-reference probe | Next-tier-up probe |
|---|---|---|
| Question | What would the best option have scored? | Is a stronger model cheaper here? |
| Cell | Top-right of the grid (top tier, high effort), or the frontier tier above the grid at low effort | One tier above the current model, at low effort |
| Applies to | A cost walk, typically a migration | A downward effort sweep on a current-generation model with a tuned prompt |
| Status | Outside the cost walk, and marked that way in the plan | Added to the sweep |
| Optional? | Skippable on a tight budget | Always included |

The quality probe exists because the walk is built to avoid the expensive corner. A migration that passes early stops without learning what the top tier at high effort would have bought, and teams usually want that number once.

The next-tier-up probe closes a different gap. A sweep that finds quality fine and cost high on a lower tier has no failure to push it upward, so a cheaper and better cell above it goes untested. Measured billing supports the concern. In one program, two draws of the top tier at low effort cost about 0.8× and about 1.5× the per-run cost of the mid tier at medium effort, and both draws solved more cases. That mid cell was drawn once and also failed the quality floor, so a bottom-up sweep would have escalated there anyway. The result shows overlapping cost bands and does not show the blind spot firing.